**500 vs. 503 on the plugin endpoints: what's the difference?**

A `500` from the Plugins API for Claude Enterprise organizations is an internal error. A `503` is usually a temporary failure.

Retry a `503` with backoff, meaning a wait between attempts, and stop at a retry limit that you choose yourself. Do this only when the request is safe to repeat. Reads, validations, served-version changes, and setting an installation setting or marketplace default all qualify. An upload might have been stored despite the error, so check before you send it again. A repeated plugin deletion or installation-setting removal returns `404` if the first attempt succeeded.